**User role or assistant role for the leftover text after a broken stream? I've seen both in old snippets.**

Both are correct, for different model generations. In the Claude Messages API, the role depends on which model produced the interrupted stream.

With Claude 4.6 and later, the continuation request adds a user message that holds the partial response plus an instruction to pick up where the model stopped. With Claude 4.5 and earlier, the partial response goes at the beginning of a new assistant message.

The steps around it are shared: save what arrived before the error, then stream the continuation. A service that calls both `claude-sonnet-4-6` and `claude-opus-4-5-20251101` therefore needs to branch on the model. Streams that use structured outputs or strict tools get no continuation at all. Discard those and resend the request.